Whenever its agent starts digesting a month of guest reviews, a hotel group's back office invents a tracking number and then can't match later progress to it. The home-made number is unnecessary. In Claude Managed Agents (beta), a bulk job started through dynamic workflows is a workflow run, and the server announces it with `workflow_run.created` on the primary thread's stream. That event carries the `workflow_run_id`, which starts with `wrun_`, along with the run's `name`, its `description` and its declared `phases`. The run's later events repeat the same id, so it works as the record's key.

```python
runs = {}

def on_run_created(event: dict):
    runs[event["workflow_run_id"]] = {
        "name": event["name"],
        "description": event["description"],  # may be None
        "phases": event["phases"],
        "status": None,
    }
```

This Python handler leaves `status` empty because a status event follows `workflow_run.created` and fills it in. Creation alone doesn't mean that the run is executing.